**Prerequisites and first move for a manual sandbox stop**

The manual stop of a self-hosted Claude Managed Agents sandbox needs two things in place: an administrator's credential and a terminal, both set up the way they are for pausing an agent. Its first move is a pause of the agent that belongs to the session, and that agent can be a coordinator. Skipping the pause leaves room for a new sandbox to repeat the tool call.